To look at a single day of project activity rather than a range, a Claude Enterprise organization passes that day as a UTC calendar date written YYYY-MM-DD, choosing 2026-01-01 or later. A request that does this must leave out `starting_date`, since the two options exclude each other. On Get Project Usage, the beta Claude API endpoint used with a `read:analytics` key, the optional parameter for this is `date`:

```
GET /v1/organizations/analytics/projects?date=2026-01-01
```